By breakfast, a plant nursery's online shop should show updated stock notes, written overnight by an agent through an MCP tool. The session started on schedule and has been stuck on its first tool call for six hours.

When a scheduled deployment in Claude Managed Agents (beta header `managed-agents-2026-04-01`) fires, no client is attached to the session. Some tool calls pause for approval: those under `always_ask`, which is the MCP default, and those under `auto` with no determination. If nothing answers, the run waits indefinitely.

The fix is a handler for the `session.status_idled` webhook that answers the paused call.

One case needs more. If the deployment was created with `async_tools` set to `{"type": "enabled"}`, its sessions have async tools, and that webhook might not fire for such a call. The nursery's backend must then also list the events of `running` sessions to find calls awaiting approval.